**Telling whether a resumed review remembered the last one**

Continuity in the Claude Cookbook's scheduled reviewer (`scheduled_review.py`, Python Claude Agent SDK) can fail slowly or outright. Slow decay shows only as a shrinking `recalled_findings` number and triggers no marker, which leaves the threshold to your own alerting. Healthy runs keep that number steady and report `same_session=True`, both on the `RESUME-LINK` line of each resumed run. An outright break means a lost session, a lost echo of the previous review, or zero recalled findings. The script still exits 0 and has a new baseline saved, but it prints a line you should alert on: `RESUME-LINK-BROKEN`.